**Q: Does the MCP Inspector put my secrets in the OS keychain when I run it in Docker?**

No. A container has no OS keychain, so the MCP Inspector's secret store in Docker depends on whether a volume is mounted on `/home/node/.mcp-inspector`.

- **No volume:** secrets are held in memory. They last for the session only and do not survive a restart.
- **With that volume:** secrets go to `secrets.json` on the volume, with mode `0600`, and they survive a restart.

The volume is added with `-v mcp-inspector-data:/home/node/.mcp-inspector`. Persistence has a cost: `secrets.json` is plaintext when no key is supplied. To encrypt it, give the container a key file through `MCP_INSPECTOR_SECRET_KEY_FILE`.